A freight-quote assistant is built on `client.beta.messages.toolRunner()`, a helper in the beta namespace of the Anthropic TypeScript SDK. Its developer wants to look at the HTTP headers coming back from the Claude API and reaches for the technique used elsewhere in the codebase, appending `.asResponse()` to the call. The method isn't there.

`.asResponse()` belongs to `APIPromise`, the promise type that most SDK methods, such as `client.messages.create()`, return. On those methods it hands back the raw `fetch()` `Response`. The tool runner helper doesn't return an `APIPromise`, which is why the technique doesn't carry over.

For `client.beta.messages.toolRunner()`, SDK middleware is the way to read response headers. The `client.messages.stream()` helper also lacks `.asResponse()`, but it has a different route: calling `.withResponse()` on the stream.